Priya runs IT for an architecture firm. A new laptop won't finish setup of the company's Claude app, and she has been emailing cropped screenshots to her Anthropic contact. The firm uses Claude Desktop on third-party (3P), the standard Claude Desktop app plus a managed configuration that activates third-party inference mode.

When installation or setup fails, she has two routes: look up the symptom in the troubleshooting guides, or generate a diagnostic report for her Anthropic representative. To create the report, she opens Claude Desktop on the laptop, goes to **Help → Troubleshooting → Generate Diagnostic Report**, and clicks **Export to file**.

The saved `.zip` file includes `managed-config.txt` (where the configuration was read from and each key's value, with secret values redacted), `provider-status.txt` (whether the provider settings are complete and valid), and `deployment-mode.txt` (whether the app is running in third-party mode).